The response of List Workspaces (`GET /v1/organizations/workspaces`, in the Claude API's beta organization API) has four top-level fields. `data` is an array of `BetaWorkspace` objects. `first_id` and `last_id` hold the IDs at either end of that array, each a string or null. `has_more` is a boolean that indicates whether more results exist in the requested page direction. The outline below leaves the Workspace objects out of `data` for brevity.

```json
{
  "data": [],
  "first_id": "first_id",
  "has_more": true,
  "last_id": "last_id"
}
```